A colleague told Elias that a new linting plugin had just been published to their team's marketplace. Elias remembers two chores from earlier installs in Claude Code: dealing with an out-of-date catalog that didn't list the plugin, and reloading before the plugin worked.

Claude Code 2.1.221 (August 4, 2026) addressed both. It changed `/plugin install` to refresh a stale marketplace catalog and retry before reporting a plugin not found. It also changed plugins installed from `/plugin` to activate immediately when safe, where earlier versions always required `/reload-plugins`.

The condition "when safe" still applies. Elias installs the plugin with `/plugin install`, and if it does not activate right away, he runs:

```
/reload-plugins
```